**Q: I'm new to multi-agent setups. I want my Claude team to finish sooner, but I honestly have no deadline or number to give it. What should I use?**

Use latency pressure. The Claude Cookbook notebook "Multi-agent teams under latency pressure and budgets" recommends it when sooner is simply better and you have no number in mind, and it needs no tuning. Every agent sees a shared elapsed-time clock, and one sentence saying that time matters is appended to the lead's task and each helper's brief:

```python
result = await run_team(QUESTION, latency_pressure=True)
```

The authors' experience is that the effect on answer quality is small, but the notebook does not measure this, so check it on your own task. The Python code defaults to `claude-fable-5-1`, and the approach is not fully tested on Claude Opus 5 and earlier models.